In the `claude.googleapis.com` service, `sessions.archive` is the Google Cloud IAM permission for archiving at two levels on Claude Models on Google Cloud (Anthropic managed). It applies to a whole session through `POST /v1/sessions/{session_id}/archive`, and to a single thread of a session through `POST /v1/sessions/{session_id}/threads/{thread_id}/archive`. Of the three predefined roles, `roles/claude.admin` and `roles/claude.user` include it, which leaves `roles/claude.viewer` unable to archive either one.